**My admin profile is the only one I have in `ant`. How do I avoid leaving it active?**

Normally you would run `ant profile activate <profile>` to move to an unprivileged profile after a privileged login. With no other profile to activate, the Anthropic CLI option is to log out of everything:

```sh
env -u ANTHROPIC_BASE_URL ant auth logout --all
```

Be aware of its reach: `ant auth logout --all` removes every profile and every credential that `ant` has, not just the privileged one. For that reason, use it for this purpose only when `ant profile list` shows nothing else to switch to. The `env -u ANTHROPIC_BASE_URL` prefix clears that variable for the command, which keeps the privileged token from reaching a proxy or gateway named there.